**The MCP pagination flow**

The pagination flow in the Model Context Protocol (MCP), as specified in version 2026-07-28, has one opening step and a loop. The client opens by sending a list request that contains no cursor. Inside the loop, the server replies with a page of results plus `nextCursor`, an opaque token for a position in the result set, and the client then sends another list request that includes that cursor.